**New to the Anthropic TypeScript SDK. Which paths do I import from when writing a browser driver for Claude?**

Two paths cover a driver for the browser toolset, which is in beta. `@anthropic-ai/sdk/helpers/beta/toolsets` exports `ToolError` along with the result, options, and context types. The types that describe each action's input are in `@anthropic-ai/sdk/resources/beta`.

```typescript
import {
  type BetaBrowserNavigateResult,
  type BetaBrowserToolsetOptions,
  type BetaScreenshotResult,
  type BetaToolsetCallContext,
  type BetaURLContext,
  ToolError
} from "@anthropic-ai/sdk/helpers/beta/toolsets";
import type {
  BetaBrowserLeftClickInput,
  BetaBrowserNavigateInput,
  BetaBrowserScreenshotInput
} from "@anthropic-ai/sdk/resources/beta";
```

`ToolError` is imported as a value because a URL policy throws it at run time. The base class you extend, `BetaAbstractBrowserToolset20260801`, also comes from the helpers path.